**Q: QC and QA keep blurring together for me while I fill in the protocol template from Anthropic's clinical-trial-protocol skill. Where does quality control fit?**

A: Quality control (QC) sits inside the quality assurance (QA) system. The template, bundled with the clinical-trial-protocol skill in the anthropics/healthcare repository, cites Section 1.47 of ICH E6, the International Conference on Harmonisation's Good Clinical Practice guidance. It defines quality control as "The operational techniques and activities undertaken within the quality assurance system to verify that the requirements for quality of the trial-related activities have been fulfilled." QA, from Section 1.46, is the broader set of planned and systematic actions for compliance, and QC is the operational verification carried out within it.